In some organizations, turning on auto-connect isn't enough to get Claude Code Remote Control working while `DO_NOT_TRACK` or `DISABLE_TELEMETRY` is set, because Remote Control is not available at all in that state. The order of steps is to remove the variable you set, see whether sessions now auto-connect, and if they don't, enable the `/config` option **Enable Remote Control for all sessions**. This restriction applies when the organization requires Trusted Devices. Organizations without that requirement let you keep the variable, given a Claude Code version that meets its requirement.